# Glossary: terms that come up with a customer-held EFS bucket

These entries apply to Claude Platform organizations that serve customers through Enterprise Frontier Safeguards (EFS), where a customer keeps their own Amazon S3 or Google Cloud Storage bucket.

**Access Transparency.** One of the things that EFS changes for a workspace. When a workspace is created with **Enterprise Frontier Safeguards** selected, which in the Claude Console happens on the Workspaces page at platform.claude.com/settings/workspaces, Access Transparency turns on and stays on permanently.

**Alerts for new files.** The customer's way of learning about a Safety Case. Anthropic sends the customer no notification, so the customer sets up alerts that fire when files arrive in the bucket.

**External key.** An optional encryption key that the customer creates in their own cloud account, separate from the bucket's key. The platform picks it in the Console's workspace dialog or passes it as `external_key_id` in the Admin API. An attached key is attached permanently, and Anthropic's record of it can't be deleted, even once the workspace is archived and the customer's user profile is deleted.

**Response file.** The file with which a customer answers a Safety Case. The platform has no way to respond on the customer's behalf. On Google Cloud Storage, the file goes in the customer's own folders.

**Response period.** The 7 days that a Safety Case allows for an answer. A customer who needs longer tells the platform before those 7 days are over.

**Transcripts.** One of the two kinds of EFS storage that the customer's bucket holds, alongside safeguards storage. On Claude Platform, the customer's Transcripts omit four things that belong to the platform: its system prompt, tool definitions, MCP server definitions, and output schemas.